The `CMA_SECRET_STORE__` environment variables mirror the `secret_store` settings of a self-hosted Claude Managed Agents server. Each name is `CMA_` plus the key in uppercase, with `__` standing in for every dot:

```
secret_store.address                 CMA_SECRET_STORE__ADDRESS
secret_store.kubernetes.role         CMA_SECRET_STORE__KUBERNETES__ROLE
secret_store.approle.secret_id_file  CMA_SECRET_STORE__APPROLE__SECRET_ID_FILE
```

A single underscore inside a key, as in `secret_id_file`, stays single. The two single sign-on settings, `auth.issuers` and `auth.refuse_server_api_key`, have no such variable, and the server reads them only from its YAML settings file.